`current_value` and `desired_state` describe where a security control stands and where it is recommended to be, in Security posture results from Claude Platform's Compliance API. Both can be `null`, for different reasons. `current_value` is `null` in two situations: the control is a manual one, or no value was read. `desired_state` is `null` when no recommended value exists for the organization being read.